# Developer FAQ: building with Claude

**I want Claude to help me write code. What do I use?**
Claude Code. It lets you code with Claude as an agentic tool in your terminal and IDE.

**Where do I manage my API access?**
On Claude Platform, at platform.claude.com. Developers go there to manage Claude API access, usage, and billing. The API reference, model guides, and prompt engineering material are in the Claude API documentation.

**I built something useful and want other people to use it inside Claude. How?**
Follow Build for Claude, the path for anyone making a plugin or connector for others. You build a plugin that people use inside Claude and list it in Anthropic's directory. A plugin is a shareable bundle of skills, connectors, and more; a connector gives Claude access to tools and data, and a skill supplies reusable instructions, scripts, and resources for a task.

**How do I tell these three apart?**
Ask what you are doing. Coding with Claude's help means Claude Code. Handling API access, usage, or billing means Claude Platform. Producing a plugin or connector that other people will use means Build for Claude.

**Is there training?**
Claude Academy at academy.claude.com has free guided courses with certificates of completion. Claude Code and the API are among the subjects, along with everyday Claude use and Cowork, the desktop product that takes a goal and returns completed work.